Daniel maintains the onboarding automation at an accounting firm. New hires should get a Zoom Phone number on day one, and leavers should have theirs taken back. He is checking which OAuth scopes, the permission strings his app requests, cover giving and removing a number.

The Zoom plugin's granular scopes reference, in Anthropic's knowledge-work-plugins repository, lists Assign a phone number to a user with `phone:write:user_number` and Unassign a phone number with `phone:delete:user_number`. Each appears in three forms:

```
phone:write:user_number
phone:write:user_number:admin
phone:write:user_number:master
phone:delete:user_number
phone:delete:user_number:admin
phone:delete:user_number:master
```

Within the Phone Numbers group, these two endpoints are the only ones listed with an unsuffixed scope alongside the `:admin` and `:master` variants. The other Phone Numbers endpoints show only the suffixed forms.